Claude Code has no specialized tools named "refactor code," "install dependencies," "Run Tests" or "Create Migration." Claude figures out how to accomplish tasks like these with the basic tools it does have, such as `bash` for running commands and `edit` for modifying files. Because its tools stay abstract, Claude Code can handle countless programming scenarios that its developers never explicitly planned for.